**Our full test-suite log is long, and Claude Code keeps saving it to a file that Claude then has to open. Can Claude just read it directly?**

Raise `bashOutputMaxChars` in a Claude Code settings file. This is the intended case for the key: output like a verbose build or a complete test log that regularly exceeds the 30,000-character default, where you want Claude to see it inline without opening the saved file.

```json
{
  "bashOutputMaxChars": 100000
}
```

The limit covers successful Bash and PowerShell commands and requires Claude Code v2.1.261 or later. Values are clamped to at most `128000`, so output longer than your limit still goes to a file, with Claude getting a preview and the path.